**Auto mode in cloud scheduled task runs**

Auto mode is a Claude Code permission mode in which a classifier model allows or blocks actions that would otherwise wait for your approval. When a run of a cloud scheduled task (formerly a routine, in research preview) starts a new session on Anthropic's cloud, the session begins in auto mode. The exception is when auto mode is unavailable, for instance because your organization turned it off or the task's model doesn't support it. The run then keeps the permission mode it launched in.